`vault_ids` (Java: `vaultIds`; PHP: `vaultIDs`; C#: `VaultIds`; Go: `VaultIDs`) takes a list of vault IDs at session creation in Claude Managed Agents (beta). A vault is a preregistered collection of credentials, and passing its ID supplies authentication for the Model Context Protocol (MCP) servers declared on the agent. This Python SDK call assumes that `agent`, `environment` and `vault` already exist:

```python
session = client.beta.sessions.create(
    agent=agent.id,
    environment_id=environment.id,
    vault_ids=[vault.id],
)
```